**My company just moved me onto its Enterprise plan. I'm new to Claude Code and thought computer use was something each person switches on for themselves, but there's nothing to switch on. What am I missing?**

On Team and Enterprise plans, where computer use is in public beta, an Owner has to turn it on for the whole organization first. Until then, the built-in `computer-use` server, which lets Claude open apps, click and type on your Mac, doesn't appear in the Claude Code CLI's `/mcp` list. Your own step comes afterward: the server is off by default, so you enable it in `/mcp`. These plans also require Claude Code v2.1.336 or later, along with macOS 14 or later.